**Non-promptable offerings with EFS on Claude Platform**

A non-promptable offering reliably limits the instructions sent to Claude, the output, or both, so your product determines what Claude is used for. With Enterprise Frontier Safeguards (EFS) on Claude Platform, such an offering can serve all of its end customers, meaning your own customers. Eligibility is required only of those who store their own safety data and review their own Safety Cases. EFS on cloud platforms, including Claude Platform on AWS, is handled separately.